**Approve and Deny for plugin publish requests in Claude**

**Approve** and **Deny** are the two choices a reviewer has after opening a member's request to publish a plugin to a Claude Team or Enterprise organization. Selecting **Approve** leads to one more step, choosing the plugin's availability for members. **Approve** can't be selected in three cases tied to the request's security scan: while the scan is pending, when it failed, or when it couldn't run.